`onUserVideoStatusChanged` is the `IZoomVideoSDKDelegate` callback in which a Zoom Video SDK app on Windows should subscribe to a user's video, because the video is ready at that point. The Zoom plugin's guide loops over the user list, checks that video is on, and subscribes through the user's canvas:

```cpp
for (int i = 0; i < userList->GetCount(); i++) {
    IZoomVideoSDKUser* user = userList->GetItem(i);
    if (user->GetVideoPipe()->getVideoStatus().isOn) {
        user->GetVideoCanvas()->subscribeWithView(hwnd, aspect, resolution);
    }
}
```

The guide says not to subscribe yet in `onUserJoin`.